**Recovering from `Couldn't resume the session.`**

`Couldn't resume the session.` means Claude Code couldn't read or process the saved transcript of a session picked through `claude --resume`. First retry with the session ID shown in the message:

```bash
claude --resume <session-id>
```

On a version before v2.1.285, a retry that fails the same way calls for `claude update` and another resume, because those versions fail when the transcript contains an entry they can't read. If the retry fails again, run `claude` to begin a new session.